A regional newspaper group gives its reporters Claude through a Claude Enterprise organization on claude.ai. The newsroom's tools developer wants a dashboard showing current members and outstanding invitations. The instructions she found tell her to have an admin create a key in the Claude Console, which doesn't match how her company is set up.

Those instructions describe a Console Admin API key, the credential for Claude Console organizations. The Admin API, which manages an organization programmatically, serves Claude Enterprise too, but with a different credential: an Enterprise Admin API key, created in claude.ai.

That key suits her dashboard, because the members, invites, and organization info (`/v1/organizations/me`) endpoints apply to Claude Enterprise organizations. Enterprise-only endpoints such as groups and custom-role reads are also open to her. Had the newspaper been on the claude.ai Team plan, the Admin API would not be available at all.